Anders staffs the help desk at an engineering firm. A developer calls because Claude Code is showing a menu of ways to log in, and she doesn't know which entry leads to the company's setup.

The menu is **Select login method**, and the firm manages Claude Code from the Enterprise Admin Console. Anders tells her to select **Your organization** if the menu lists it. If it isn't listed, she selects **Claude account with subscription**. After either choice, she selects the firm's organization in the browser again.

The choice matters because console settings reach Claude Code only through a sign-in to the organization. If a developer signs in with other credentials, the firm's settings aren't applied in the terminal or in VS Code.